A graduate student in biostatistics has not yet decided which patient characteristics to adjust for, and she suspects the lab values in her trial will be skewed. She wonders whether the protocol can go forward with these questions partly open. Section 9.4.1 (General Approach) of the clinical trial protocol template in Anthropic's clinical-trial-protocol skill, in the anthropics/healthcare repository, covers both, as a guide and where appropriate.

It suggests indicating whether covariates will be pre-specified in the protocol's later subsections or later in a Statistical Analysis Plan (SAP), a formal document that the template says should be completed prior to database lock and unblinding. It also suggests stating whether checks of the assumptions underlying statistical procedures, such as normality, will be performed, and whether corrective procedures such as transformation or nonparametric tests will be applied. She notes the SAP deferral and describes her normality check.